Teachers feel the effects of AI on education more directly than anyone, and the human, relational core of their work is something an algorithm cannot reproduce. Meanwhile, AI is already reshaping schooling, and current decisions will affect classrooms for years to come. It follows that educators should be in the room when those decisions are made. This reasoning is the stated purpose behind everything a facilitator delivers with Claude Academy's AI Fluency for pK-12 Train the Trainer kit.